**Q: I assumed Claude Opus 5.6 has the same model string everywhere, so I planned to reuse my Claude API config on Amazon Bedrock. Is that fine?**

No, Bedrock is the one platform where the string changes. On Amazon Bedrock (bedrock-runtime), the model ID for Claude Opus 5.6 is:

```text
global.anthropic.claude-opus-5-6
```

The other five platforms share the short form:

```text
claude-opus-5-6
```

Those five are the Claude API, Microsoft Foundry, Claude Platform on AWS, Claude Models on Google Cloud (Google managed), and Claude Models on Google Cloud (Anthropic managed). Be careful with the two AWS routes: Claude Platform on AWS takes `claude-opus-5-6`, while Bedrock takes the `global.anthropic.` prefixed ID.